A consultant would rather not type install commands by hand, so he hands the job to his coding assistant. He is curious what it should ask him before touching his machine.

The τ-bench setup guide in Anthropic's `anthropics/cwc-workshops` repository includes instructions addressed to Claude Code for this case. Before executing anything, Claude Code is told to use the `AskUserQuestion` tool to confirm two preferences in one shot:

1. The installer, either `pip` in a fresh venv or `uv`, so that it runs the matching commands and prefixes `tau2` with `uv run` if needed.
2. Where to clone the repository, with a `tau2-bench/` subfolder of the current directory as the default.

The operating system is not among the questions, because the guide tells Claude Code to detect it from the environment. Claude Code is then to adapt the guide's commands to the answers rather than run them verbatim.